# Finding out why a session has no Code Mode

When you expected Claude Code to run tool calls from JavaScript and the session came up without that experimental feature, there are two places to learn the cause. One is `/status`. The other is a notice close to the top of the session that reads `Code Mode (experimental) isn't available` and continues with the reason. Fixing the cause is the first step, and the second is to begin a new Claude Code session.